**Q: I'm new to this. Employee onboarding touches several kinds of expertise, so it needs a full multi-agent system, doesn't it?**

Anthropic's "Building Effective AI Agents" guide points elsewhere. It treats employee onboarding, compliance workflows and standard analysis tasks as multi-domain but predictable problems, and matches them to sequential or parallel workflows. Workflows suit cases where the steps can be mapped out but each stage needs different expertise.

The guide places two other tiers on either side. Single-domain problems, such as answering product questions, processing returns and generating reports, go to single agents, which handle them efficiently. Multi-agent architectures are matched to complex, open-ended problems like strategic analysis, research projects and system troubleshooting, which must be broken into smaller parts and different approaches.